**I'm trimming our LiteLLM config for Claude Desktop single sign-on. The key URL and issuer already point at our tenant, so can I delete `JWT_AUDIENCE`?**

Keep it, because that line is required. The gateway should accept a bearer token only when your tenant issued it for this specific application. If `JWT_AUDIENCE` is missing, LiteLLM accepts tokens issued to any application in your tenant, not only the one you registered for Claude Desktop.

Set it to that application's client ID, which in Microsoft Entra ID is the Application (client) ID on the overview page:

```yaml
environment_variables:
  JWT_PUBLIC_KEY_URL: https://login.microsoftonline.com/YOUR_TENANT_ID/discovery/v2.0/keys
  JWT_AUDIENCE: YOUR_CLIENT_ID
  JWT_ISSUER: https://login.microsoftonline.com/YOUR_TENANT_ID/v2.0
```